**Two `inline_agents` switches to set after leaving `coordinator`**

`inline_agents` appears under both `subagents` and `workflows` in the `multiagent_20261001` block of Claude Managed Agents (beta). Each is on by default and lets agents be defined on the fly. The `coordinator` type used only listed agents, so a migration disables `subagents.inline_agents` to preserve that. With workflows on, `workflows.inline_agents` is disabled too, and the same agents are named in `workflows.predefined_agents`. In Python, with `reviewer` a stored agent:

```python
multiagent = {
    "type": "multiagent_20261001",
    "subagents": {"type": "enabled", "predefined_agents": [reviewer.id],
                  "inline_agents": {"type": "disabled"}},
    "workflows": {"type": "enabled", "predefined_agents": [reviewer.id],
                  "inline_agents": {"type": "disabled"}},
}
```